Packaging code written to create plugins in a Claude Enterprise organization can be reused to publish later versions through the Plugins API. Both requests carry `files[]` and `release_notes`, and both follow the same upload requirements. On a version upload, breaking those requirements returns `400`, while exceeding 200 MB of request body returns `413`. One extra check applies only to versions, and it ties the archive to the plugin it updates: the manifest's `name` has to be identical to the plugin's `name`, otherwise the result is `400`.